Pairing a stronger agent model with a weaker consultant is not allowed in Claude Managed Agents (beta). When a session's primary thread is to get mid-turn guidance from a second model, that second model must match or exceed the agent's own model in capability and must also clear a minimum capability bar. To find out whether two specific models work together, consult the advisor tool's model compatibility table, which governs the `advisor` setting in the `multiagent` block (unavailable on Amazon Bedrock).